`"dl-1"` is a sample `download_id` that links two results in the Claude API's browser use tool (`browser_toolset_20260801`). First, a click on "Download price list (CSV)" (element `ref_8`) returns a `download_started` entry with that ID and the file's final URL after redirects. The download then ends during a later `screenshot` call. That result contains the image, a text block such as `Screenshot captured.`, and a `browser_state` block (the tab and side-effect report) with the full `tabs` list and this `state_changes` entry:

```json
{
  "type": "download_completed",
  "download_id": "dl-1",
  "url": "https://example.com/pricing/price-list.csv",
  "path": "/home/user/downloads/price-list.csv",
  "size_bytes": 48213
}
```